**Grading end-to-end answers with a judge model in the Claude Cookbook RAG guide**

Retrieval Augmented Generation (RAG) gives Claude material from a knowledge base so that it can answer domain-specific questions. The Claude Cookbook guide on RAG, published July 2, 2024, measures retrieval and end-to-end performance separately. The end-to-end measurement relies on a judge model, a second model that compares two texts: the Generated Answer that the pipeline produced and a reference called the Correct Answer. In the recorded run, Claude 3 Haiku generated the answers and Claude 3.5 Sonnet judged them.

Each verdict has the same shape, a written explanation followed by a flag set to true or false:

```
<content>
<explanation>...</explanation>
<is_correct>true</is_correct>
</content>
```

The explanations from Claude 3.5 Sonnet show a pattern. An answer earned `true` when it held all the critical information from the Correct Answer and contradicted none of it. Added details, examples or metrics carried no penalty. One reference named accuracy, cost and speed, and the generated text passed although it also listed F1-score, consistency and interpretability.

Staying on topic was not enough. An answer received `false` when it missed the key distinction in the reference and made other claims in its place, even though it discussed the same subject.

This kind of evaluation takes time. The recorded set had 100 questions, averaged roughly 6 to 7 seconds each, and needed about 9.5 minutes to reach question 89. Those timings come from Claude 3-era models. A full run may also hit rate limits, depending on usage tier, and anyone conserving tokens can consider skipping it.